**Q: I tend to talk in shorthand, like "the BDR team" or half a play name. How does Claude match that to real records in the Common Room manager-report skill?**

The manager-report skill in the partner-built Common Room plugin has a method for each kind of name. For a team, Claude lists Personas (the objects that represent teams) and matches with abbreviations allowed, so "BDR" finds "Business Development Representative". For a rep, it runs a query on the team with `groupBy: ["rep"]` and reads `repId`. Plays are looked up as objectType `Segment`, with a `stringFilter` on `segmentName` using `like`. Near-duplicate play names are common, so the skill tells Claude either to ask which play was meant or to say which one it used.